Long computations in the Claude API's code execution tool run against a per-cell limit of 90 seconds. Claude can plan such work around the limit when the tool description states it. That disclosure came with a tool version supported from June 11, 2026, which needed no beta header. Its identifier is `code_execution_20260521`.